To keep Claude Tag answering in a Slack channel that has a guest, but with only the Bundles attached directly to that channel, send this value:

```json
{"type": "channel_only"}
```

claude.ai labels it **Channel only**, and the request returns `400` if the organization doesn't have it available. The alternatives are answering (`{"type": "allow"}`, **Full access**) and not answering (`{"type": "restrict"}`, **Restrict**). Whichever is chosen affects everyone in the channel while the guest is there. The setting is `guest_policy` in the Claude Tag API (beta, Claude Enterprise organizations only).